Values like `"xlsx"` and `"skill_abc123"` can sit side by side in the skills of a Managed Agents agent on Claude Platform, yet they identify different kinds of skill. The first is the name of an Anthropic skill. The second is an ID from the Skills API, which is how an agent refers to a custom skill. In the Python SDK, both go in the `skills` argument of `client.beta.agents.create()`:

```python
skills=[
    {"type": "anthropic", "skill_id": "xlsx"},
    {"type": "custom", "skill_id": "skill_abc123"},
]
```

Each value is stored in `skill_id`, paired with `"anthropic"` or `"custom"` in the `type` field.